**JWT library veteran here. My defaults expect `typ` to be `JWT` and one pinned public key. What needs changing for agent tokens from a self-hosted Claude Managed Agents server?**

Change both. For these agent identity tokens, require `typ` in the header to equal `agent+jwt`.

Choose the key by ID instead of pinning one. The key set is at `<issuer>/.well-known/jwks.json`, where `<issuer>` is your issuer URL, such as `https://agents.example.com`. If the server sets `jwks_uri`, the key set is at that URL instead. The right key is the one whose ID matches `kid` in the token's header, and the signature must verify under it. For an RSA key, the algorithm is `RS256`.

These checks cover the header and signature only. The claims, including `iss`, `aud`, `exp`, `iat`, `token_use` and `agent_id`, must pass as well.